**How many memory directories should an administrator create for a self-hosted worker?**

One. Whether a Claude Managed Agents session (beta) attaches a single memory store or several, the person setting up a self-hosted host prepares only the shared parent. The subdirectories for individual stores are the worker's property: it creates them as it claims a session, and a hand-made one causes the work item to fail. The worker's user must be able to write to the parent, since the worker adds and removes directories there. That parent directory is `/mnt/memory`.